**I switch between Claude Desktop and the terminal. Is there one place to decide which credentials sandboxed Claude Code commands can read?**

Yes: `~/.claude/settings.json` on the machine that runs the session. It governs what Bash-sandboxed commands can read in both Claude Desktop sessions and terminal sessions. There are two kinds of edits:

- To hide a location, add a `deny` entry for its path to `sandbox.credentials.files`. Examples are `~/.aws` and `~/.claude/.credentials.json`.
- To let commands read a location that your session hides by default, add its exact path to `sandbox.filesystem.allowRead`.

If your organization restricts `allowRead` to managed settings, ask your administrator to add that entry. Explicit entries matter because some Desktop sessions leave the default-hidden credential locations readable.